Three later events typically bring a Claude app's eval back into use: a prompt gets rewritten, a quarter's worth of new traffic accumulates, or the next model becomes the candidate. Each calls for the same runner, inputs and grader to be available again, so keeping them in version control is the suggested default. Skipping the commit suits only a throwaway measurement that will never be repeated. This recommendation appears as "Commit the eval (Recommended)" at the end of `/claude-api build-eval`, the eval-building workflow of the claude-api skill.